To see when a Claude Managed Agents deployment last ran on its schedule, the Anthropic Terraform provider reports the actual start time of the latest scheduled run. A manual run leaves this value unchanged, and until one scheduled run has completed it stays null. Archiving the deployment does not erase it. The read-only attribute is `last_run_at`, nested under `schedule.cron` in `anthropic_beta_deployment`.